A graduate student asks Claude Code to generate very long files for her simulation project and wants to know how much a single response can hold on Claude Opus 4.6, and whether Sonnet 4.6 has a similar ceiling.

Claude Code 2.1.77 raised two limits on output tokens, the units that measure the length of a response. The default maximum output token limit for Claude Opus 4.6 went up to 64k tokens. The upper bound went up to 128k tokens, and that change applied to both Opus 4.6 and Sonnet 4.6. The two numbers differ in scope: 64k is the default she gets on Opus 4.6, while 128k is the ceiling for either model.